Nobody at a small event-ticketing company can say where the Claude API money goes. There is a seat-finding chat, a refund agent and a nightly job that writes venue descriptions, and past attempts at saving were scattered guesses.

The claude-api skill has a workflow for a holistic cost pass:

```
/claude-api cost-optimize
```

It examines request shape, caching, loop structure, output, batching, effort and model, in ordered steps. Step 0 establishes three things: the scope, the quality bar and the baseline. The order after that matters, since levers that leave output quality intact come before levers that exchange cost for intelligence. Step 3 validates changes against the project's eval once one exists. Step 4 finishes with two deliverables, the cost profile and the changes.

The workflow is interactive by design, so the developer should expect questions where context is missing or a step would spend real money.